What does C# code get back when it fetches a file from the Claude Files API? The result is a response object, and the content is read from it in a second step. With the Anthropic C# SDK (12.41.0 or later, no beta header), passing a file ID such as `file_011CNha8iCJcU1wXNR6q4V8w` to `client.Files.Download` produces an `HttpResponse`. Code that wants the body as text calls `ReadAsString()` on it, and code that wants a stream calls `ReadAsStream()`.

```csharp
using var response = await client.Files.Download("file_011CNha8iCJcU1wXNR6q4V8w");
await using Stream content = await response.ReadAsStream();
```